Over two years, a monorepo team has spread its Claude Code instructions across many files. No single CLAUDE.md is huge, but there are a lot of mid-sized ones, and several pull in more text through @-imports. The tech lead asks whether anything will warn him when the total grows too big.

The large CLAUDE.md startup notice does that as of Claude Code 2.1.281. The release improved the notice to also count instruction files together. Because of that combined count, many mid-sized files and @-imports are now caught, which is the pattern in his repository. He doesn't need any one oversized file for the notice to apply: the combined size of the instruction files is counted when Claude Code starts.